**Queue team operations in the Zoom Contact Center API**

`assignQueueTeams` assigns teams to a queue, `batchDeleteQueueTeams` unassigns multiple teams from it, and `deleteQueueTeam` unassigns exactly one team. The first two share the queue's `teams` path and are told apart by method, POST versus DELETE. The single-team removal adds `{teamId}` to the path.

```
POST   /contact_center/queues/{queueId}/teams           assignQueueTeams
DELETE /contact_center/queues/{queueId}/teams           batchDeleteQueueTeams
DELETE /contact_center/queues/{queueId}/teams/{teamId}  deleteQueueTeam
```